Tomás, a hospitality worker looking at office jobs, keeps his resume in Google Drive. Each time he wants feedback from Claude, he exports the file as a PDF, saves it to his desktop and attaches it to the chat.

The Google Drive integration in Claude removes that routine. With the integration toggled on, Claude reads a document such as his resume straight from Drive, so no PDF upload is needed.

The steps are short. Tomás toggles on the Google Drive integration, which gives Claude access to his resume. He then writes his request, for example asking Claude to compare the resume with the job postings he has linked and to point out his skill gaps. For career planning, the resume is the context Claude needs to give personalized recommendations, and Drive is the way to supply it without exporting anything.